Closing the direct path to Anthropic too early can disconnect a live MCP tunnel in Claude Enterprise, because a tunnel client that lacks the forward proxy's address still depends on that path. For a running stack that is switching to an HTTP forward proxy, the order is therefore fixed: keep direct access, confirm that the tunnel client uses the proxy, and only then close the route. The confirmation comes from the tunnel client's `doctor` command.